# Case Study: An Afternoon Research Task Across Desktop and Phone

Marcus has a Pro plan and the new Claude experience, which combines Claude Cowork and chat. He needs a comparison of software for his small team.

At his desk he types: "Research the top project management tools for small teams and write up a comparison. I'll check back later." He supplies no list of steps. Given an outcome, Claude works out the steps on its own, which can include searching the web, reading files, running code, and combining the results. Since several tasks can run together, Marcus starts a second one before leaving.

He closes his laptop. The research uses no files or apps on his computer, so it keeps running in the cloud. A task that did use them would have needed Claude Desktop to stay open.

In a café he opens Claude Mobile, where the task from his desk is visible. He reads its progress, replies to a question from Claude, and narrows the scope to three tools. Starting a new task from the phone is also possible, and Claude would keep working on it in the cloud.

Back home, the comparison is waiting in the conversation. Marcus asks Claude to fill in a vendor's demo request form. Claude can open sites, read, click, and complete forms through his own Chrome browser with Claude in Chrome, or through the browser built into Claude Desktop while that app is open.

Finally he asks for a deck. On paid plans, Claude Slides makes presentations, alongside Claude Design for on-brand visuals and mockups and Claude Docs for living team documents. He edits one slide himself and shares the deck by link; exporting was the other option.